**`tools` versus `allowedTools` in the Claude Agent SDK**

The `tools` option limits a Claude Agent SDK agent's built-in tools to the set you pass. The `allowedTools` option, spelled `allowed_tools` in Python, does something else: it pre-approves the tools it lists. Take this TypeScript configuration:

```typescript
options: {
  allowedTools: ["Read", "Glob"],
  permissionMode: "acceptEdits"
}
```

`Read` and `Glob` are auto-approved, yet the agent can still call other tools, subject to the permission mode. Here `"acceptEdits"` auto-approves file edits, so the agent can edit files although `Edit` is not listed.